A graduate student in history, Amara, has two habits when an AI model answers her. She either pastes the answer into her notes unexamined or, if it looks off, abandons the conversation. She would like a disciplined way to judge a response and improve it.

"AI Fluency: Framework and foundations," an open online course on Claude Academy, teaches this directly. Learners practice critical evaluation of three things: the AI's outputs, its processes, and its behavior. They then refine results through the Description-Discernment loop. The loop takes its name from two of the four competencies in the course's 4D framework, Description (communicating clearly with AI) and Discernment. The remaining two are Delegation and Diligence. For Amara, the course adds a third option to accepting or quitting, which is to evaluate the result and refine it.